To have Claude find recipes or reviews online, a user may or may not need to switch something on. Users of the new Claude experience will find no toggle for it, since Claude goes to the web on its own when a search is helpful. Everyone else should check the chat bar and make sure the setting called Web Search is enabled.